A script at a crowdfunding site reports on `slab/` and `media/` in the company's Claude-connected Amazon S3 bucket, but it misses paths such as `safeguards-data/slab/`. The developer isn't sure whether these nested folders play by separate rules.

They don't. When an Enterprise Frontier Safeguards (EFS, beta) customer-owned bucket on Claude Platform uses `safeguards-data/`, the prefixes beneath it are treated like their namesakes at the top of the bucket, for both deletion and version protection. For example:

- Under `safeguards-data/slab/`, only the lifecycle rules can permanently delete an object version, provided versioning is on and the bucket policy keeps `NobodyHardDeletesSlabVersions`.
- Under `safeguards-data/slab-manifest/`, objects build up because Anthropic's software never deletes them.
- Under `safeguards-data/media/`, the media-erasure role can permanently delete object versions.

The script should cover both locations with the same logic.